Each child organization's Access Transparency transparency log is a distinct log, separate from those of its siblings. In this beta feature of Anthropic's Compliance API, a log is identified by its origin, a fixed string of the form `axt.anthropic.com/<your organization UUID>` that never changes for the life of the organization. Two children therefore have two logs and two origins. A parent organization verifies them one at a time, in separate verifications, even though its parent-organization key can read every enrolled child's log.